**Project A has an archived tag value and my Claude Admin API call to set it succeeds. The same value fails on project B. Bug?**

That's the intended behavior of the project tags beta. Project A already has the value, and sending a value that a project already has changes nothing and always succeeds, whether the value or its whole tag key is archived. Project B doesn't have it, and an archived value can't be set on a project that lacks it.

An archived tag key is restricted further. You can't give a project a new value for that key, and you can't add values to the key's list. Removing the key's value from a project is still allowed.